**`Cd` permission rules in Claude Code**

`Cd` permission rules govern the `/cd` command in Claude Code. That command, run as `/cd <path>`, moves a session to a different primary working directory and applies the new directory's project configuration. With `Cd` rules you can restrict the targets that `/cd` may move to, or disable them.